Capping the number of consultations, limiting advice length in tokens, or tuning cache behavior cannot be done through the advisor configuration of Claude Managed Agents (beta), because `max_uses`, `max_tokens` and `caching` are not fields there. A developer states only that the advisor is on and which model plays the role. Both choices go into one object with exactly two fields, `{"type": "enabled", "model": "<model id>"}`, which is set as `advisor`, a member of its own in the agent's `multiagent` block.